**Writing operator messages for Claude Tag Bundle errors**

An internal command-line tool edits Claude Tag Bundles, the objects that hold instructions, repositories, plugins, credentials, and domain entries. It calls the Claude Tag API, a beta for Claude Enterprise organizations only. These are suggested messages for the refusals it can receive.

| Response | Message to print |
| --- | --- |
| `400` `bundle_on_call` | "This is the on-call Bundle that claude.ai attached during an on-call setup. You can list and read it here. Change its contents in claude.ai." |
| `404` | "Not found. If Claude Tag manages this Bundle for itself, as with a channel's own Bundle, the API never lists or returns it." |
| `400` `plugin_limit_exceeded` | "A request that adds a plugin may carry 200 distinct IDs at most. A longer list is accepted only unchanged or shortened." |
| `400` `cmek_operation_unsupported` | "Your organization uses a customer-managed encryption key (CMEK), which blocks additions." |
| `400` `cmek_not_ruled_out` | "Your organization uses CMEK, is approved for it, or has a setup in which Anthropic cannot rule out such a key." |
| `403` `remote_sessions_not_enabled` | "Your organization isn't enabled to run Claude's sessions in the cloud." |
| `503` on every add | "This can happen when the organization stores its data outside the US." |

Two messages need careful wording. `cmek_not_ruled_out` doesn't prove that a key is in use, because an organization that is only approved gets exactly this code on an add. Likewise, `403` `compliance_configuration_restricted` has more than one cause: a restricted compliance configuration produces it, and it is also one of the three answers that an organization using CMEK can get when adding.

For every message about the organization, close with a pointer to the Anthropic account team, which can say what the organization is able to change.